Telemetry destination writes on Claude Platform, meaning requests that create, change or delete a destination, have to be authenticated with an `org:admin` OAuth token. An API key can't stand in for it, not even an Admin API key (`sk-ant-admin...`) that covers most other organization management endpoints. The token travels in the `authorization: Bearer` header. Anthropic's SDKs and the `ant` CLI pick it up from `ANTHROPIC_AUTH_TOKEN`, as long as `ANTHROPIC_API_KEY` isn't also set.